**`client.beta.environments.work.worker(...)`**

`client.beta.environments.work.worker(...)` is a method of the Anthropic TypeScript SDK that composes the whole worker loop for a self-hosted environment, the work queue from which managed-agent sessions are claimed. The loop polls for work, then sets up the workdir and downloads the session agent's skills. It runs the tools while heartbeating the work-item lease, force-stops on exit, and loops again.